**Making the `aiohttp` extra resolve from any package index**

The Anthropic SDK for Python has an `aiohttp` extra, and its repository is arranged so that this extra resolves from any package index. To achieve that, the SDK does not depend on the outside package that provides its aiohttp-backed transport. It ships a copy of that package's code within its own source tree, a practice known as vendoring. The package handled this way is httpx-aiohttp.